The busy dot in Samir's writing app stayed lit long after the requested work was done, and authors kept asking what the agent was up to. The cause was housekeeping tasks being counted along with real work. Samir's app uses the Claude Agent SDK for TypeScript and lights the dot from task messages. Version 0.3.247 added an optional `ambient` flag to `task_started`, `task_notification` and `background_tasks_changed` task entries, so that hosts, meaning the applications running the SDK, can exclude housekeeping tasks from activity indicators. On 0.3.247 or later, Samir filters out entries that carry the `ambient` flag in all three places before counting active tasks. Since the flag is optional, entries without it still count toward the dot.